**`admin_request_created`, `admin_request_resolved` and `admin_connector_request_resolved`**

`admin_request_created` is the Claude Compliance API activity type for an admin request made by an org member: a seat upgrade, role upgrade, limit increase, join org request or end-user invite. `admin_request_resolved` records that a member's request for admin action was approved or dismissed, and it is written even when the decision changed nothing else about the member. `admin_connector_request_resolved` records an admin approving or dismissing pending member requests to enable an MCP connector. All three appear in `GET /v1/compliance/activities`.